While testing a hiking trail viewer on his phone, Mateo drags up on the card and the whole Claude chat moves instead of the card's contents. Swiping sideways through trail photos works fine, so he suspects a bug in his touch code.

Nothing is broken. The viewer is an MCP App, an interactive interface rendered in the conversation, and on mobile touch devices Claude's conversation view owns vertical scrolling. When the app is rendered inline, a vertical pan that starts inside it goes to the conversation scroll and not to the app's content. This keeps a tall widget from trapping the user.

Taps work normally, as do horizontal gestures such as swiping a carousel or panning a map. Mateo can build his inline interactions around those, and use `ui/request-display-mode` to request fullscreen if he needs vertical scrolling of his own.